**Q: So my agent has to dig through a big pile of files before it can answer anything, and all that file content ends up stuffing the main conversation. I'm on the Claude Agent SDK. Any trick for keeping it out?**

Delegate the digging to a subagent, a separate agent instance that your main agent spawns for a focused subtask. Subagents in the Claude Agent SDK run in their own conversation, and their intermediate tool calls and results stay there. Only the final message goes back to the parent.

Take a subagent named `research-assistant`. It can explore dozens of files, and none of that content accumulates in the main conversation. What the parent agent gets is a concise summary of the findings instead of every file the subagent read along the way.